# Questions Developers Ask About Tracing Anthropic TypeScript SDK Calls

**Do I have to pass tracing options to the client?**

No. In OpenTelemetry, a span is a timed record of one operation, and a tracer provider is the object that creates and processes spans. When a global tracer provider, a context manager and a propagator have been registered, a bare `new Anthropic()` from `@anthropic-ai/sdk` emits spans for calls like this one:

```typescript
const client = new Anthropic();
const message = await client.messages.create({
  model: "claude-opus-5-6",
  max_tokens: 1024,
  messages: [{ role: "user", content: "Hello, Claude" }],
});
```

**When should the provider be registered?**

Ahead of the first call you want traced. The registration line is `trace.setGlobalTracerProvider(provider)`, where `trace` is imported from `@opentelemetry/api`.

**How can I watch the spans without any backend?**

Use the console exporter. All three classes below are exported by `@opentelemetry/sdk-trace`, and each SDK span is printed to the console:

```typescript
const provider = new TracerProvider({
  spanProcessors: [new SimpleSpanProcessor({ exporter: new ConsoleSpanExporter() })],
});
trace.setGlobalTracerProvider(provider);
```

**My console fills up with spans from a client I don't care about. Can I silence only that one?**

Yes. Build that client with tracing switched off and leave the global registration in place for the others:

```typescript
const quietClient = new Anthropic({ openTelemetry: false });
```

**Is the provider the only thing to register?**

It is one of three pieces. The context manager is what allows SDK spans to sit beneath spans your application opens. The propagator is what the SDK uses to send the `traceparent` and `baggage` headers, and it needs its own registration because `TracerProvider` does not supply one.